**If I tell Claude to quit adding so much error handling and so many helpers, won't it drop validation entirely?**

Anthropic's sample prompt against overengineering, a tendency of Claude Opus 4.5 and Claude Opus 4.6, draws the line more carefully than that:

```text
- Defensive coding: Don't add error handling, fallbacks, or validation for scenarios
that can't happen. Trust internal code and framework guarantees. Only validate at system
boundaries (user input, external APIs).

- Abstractions: Don't create helpers, utilities, or abstractions for one-time
operations. Don't design for hypothetical future requirements. The right amount of
complexity is the minimum needed for the current task.
```

Validation stays at system boundaries, meaning user input and external APIs. What the prompt removes is handling for impossible scenarios and distrust of internal code or framework guarantees. The second rule targets helpers built for an operation that happens once and designs aimed at requirements you may never have.